Rosa drives for a delivery company and uses an Android phone. Her brother closed his Claude account on an iPhone and read her his steps, but her screen looks different.

Claude for Android has its own sequence:

1. Open the Claude app and tap the menu button in the upper left corner.
2. Tap your initials in the lower left corner.
3. Tap "Profile."
4. Under Account Actions, tap "Delete Account."
5. Tap "I Understand" to confirm.

Deleting the account is permanent and ends access to conversations, projects and saved data, so Rosa should export anything she wants to keep on web or desktop beforehand. On a Pro or Max plan, she cancels the subscription and waits for it to lapse first. If she must contact support instead, her account settings will note it.